The verification wave, a second round of subagents that tries to refute the first round's results, survives unchanged when the Claude API's Python orchestration mode example is hardened for production. So do three other patterns: the mode reminders sent as mid-conversation system messages, the standing consent to fan out written into the tool description, and journaling. None of them needs a redesign. The work goes into the execution substrate around them, which has to become more robust.